# Code review: a pkill pattern that Claude Code refused

Claude tried to stop a helper process on a Linux machine with this Bash tool call:

```bash
pkill -f cli
```

In this session the short substring also matched the Claude Code process, and the Bash tool result held a refusal:

```text
pkill: refusing to run — this pattern matches the Claude CLI process (PID 12345). Narrow the pattern, or target your own children with `pkill -P $$ ...`.
```

**Why it was refused.** Claude Code tests the pattern of a `pkill` or `pkill -f` command with `pgrep`. When its own process ID appears in the result, it refuses to run the command. This refusal happens on Linux only. Before v2.1.214 the command ran on Linux, and a pattern that matched ended the Claude Code session in the middle of a turn.

**First revision: narrow the pattern.** Replace the substring with something that matches only the intended process, such as the full path of the target binary:

```bash
pkill -f /opt/tools/bin/report-cli
```

**Second revision: restrict the match to children.** If the current shell started the process, add `-P $$` to the pattern. The match then covers only the shell's own child processes:

```bash
pkill -P $$ -f cli
```

**Where the user sees it.** The refusal is part of the Bash tool result, and no banner is shown in the terminal. Claude usually revises the command without being asked.